`zoom` is the self-contained tool defined in the Claude Cookbook's Python zoom tool notebook, and the developer implements it. Claude calls it with absolute pixel coordinates:

```
zoom(x1, y1, x2, y2)
```

The developer's `handle_zoom()` implementation then crops that region from the full-resolution original image and returns a magnified crop that fills the image budget, meaning the model's limit on image size and visual tokens. Because the tool is self-contained, it can be lifted into any project.